**Which words in a technician's note does the breakdown-diagnosis skill treat as red flags?**

The reference for the breakdown-diagnosis skill in Anthropic's Claude for Manufacturing plugin singles out "again" as the highest-signal word in a close-out note, the text a technician writes when closing a maintenance work order. Alongside it are "still," "same as last time," "temporary fix," and "needs proper repair when we have time." Each of these is a technician saying that the problem has not been resolved. The skill tells Claude to read what the words actually say, throwaway ones included. In "Bearing was hot, replaced, coupling was misaligned again," the last word is what reveals a recurring cause.